Claude Haiku 5.5 shares its tokenizer with Claude 4.7 and later models. A tokenizer is the component that splits text into tokens, the units in which the Claude API measures input and output. This newer tokenizer differs from the one in Claude Haiku 4.5, even though both models carry the Haiku name. A token count recorded on Claude Haiku 4.5 therefore came from a different tokenizer and doesn't describe how Claude Haiku 5.5 counts that same text.